**Testing a claude-tag-plugins script**

Scripts in anthropics/claude-tag-plugins, the repository of plugins that connect @claude to SaaS services, are tested against a real service by exporting the relevant environment variables and then running the script directly. The example in CONTRIBUTING.md uses the enterprise-search plugin. It sets `GLEAN_BASE_URL` and `GLEAN_API_TOKEN` to placeholder values and calls `es_search.sh` with a test query:

```sh
export GLEAN_BASE_URL="https://your-company-be.glean.com"
export GLEAN_API_TOKEN="your-token"
enterprise-search/skills/enterprise-search/scripts/es_search.sh "test query"
```